A fitness app already has a workout-plan generator calling the Claude API with an Idira Secure Workload Access (SWA) identity. A new nightly analytics job needs different access, and the developer's first idea is to widen the existing rule so that it covers both.

Workload Identity Federation rules should stay narrow, with one federation rule for each Anthropic service account. A rule matches a workload's SPIFFE ID (its SWA identity) and targets the service account that the workload acts as. For a workload with different access, create a new service account and a new rule. The analytics job's rule carries its own `subject_prefix` and points at the new account:

```json
"target": {
  "type": "service_account",
  "service_account_id": "svac_..."
}
```

Then set the new IDs on the job as `ANTHROPIC_FEDERATION_RULE_ID` and `ANTHROPIC_SERVICE_ACCOUNT_ID`. The generator's rule stays unchanged.